**Can we keep Anthropic's reviewers handling Safety Cases while our EFS data sits in our own bucket?**

No. Enterprise Frontier Safeguards (EFS, in beta) needs Anthropic Human Review to be off, and your own team reviews the workspace's Safety Cases.

How it gets turned off depends on the route. Saving a workspace with a customer-owned bucket in the Claude Console turns Anthropic Human Review off, which can take up to 2 hours. An Admin API attach alone doesn't, so the workspace update sets `inference_data_privacy.human_review` next to the storage field. In Python, the argument looks like this:

```python
inference_data_privacy={
    "safeguards_storage": {
        "type": "external",
        "external_storage_id": "estrg_01SDCCSbTxrXDpWc1phhtcfK",
    },
    "human_review": {"type": "disabled"},
},
```

If review is still on, the attach fails with the code `human_review_on_with_external_storage`.